Someone using Claude Code in the Claude desktop app may not want to answer approval prompts, yet still want risky actions stopped. The Code tab has a setting for that case: actions are checked in the background by a classifier, and those it finds risky are blocked rather than put to the user as a question. Among the permission modes, which also include Manual, Accept edits, and Plan, this one is named Auto.